# Session event data types in the Claude API's beta webhooks

The Claude API's webhooks, which are in beta, describe each event with an event data object. The name for all of these objects together is `BetaWebhookEventData`, a union type, meaning that any given value is exactly one of its members. The union has 51 members. `BetaWebhookSessionCreatedEventData`, `BetaWebhookSessionPendingEventData` and `BetaWebhookSessionRunningEventData` are three of them.

Many members concern sessions, and their names fall into recognizable families.

**The session itself.** Eight types cover a session being created, pending, running, idled, requiring action, updated, archived and deleted:

- `BetaWebhookSessionCreatedEventData`
- `BetaWebhookSessionPendingEventData`
- `BetaWebhookSessionRunningEventData`
- `BetaWebhookSessionIdledEventData`
- `BetaWebhookSessionRequiresActionEventData`
- `BetaWebhookSessionUpdatedEventData`
- `BetaWebhookSessionArchivedEventData`
- `BetaWebhookSessionDeletedEventData`

**Session status.** Four types have `SessionStatus` in their names: `BetaWebhookSessionStatusIdledEventData`, `BetaWebhookSessionStatusRescheduledEventData`, `BetaWebhookSessionStatusRunStartedEventData` and `BetaWebhookSessionStatusTerminatedEventData`.

**Session threads.** Three types have `SessionThread` in their names: `BetaWebhookSessionThreadCreatedEventData`, `BetaWebhookSessionThreadIdledEventData` and `BetaWebhookSessionThreadTerminatedEventData`.

Some words recur across the families, so the full name matters. "Idled" appears in all three: `BetaWebhookSessionIdledEventData`, `BetaWebhookSessionStatusIdledEventData` and `BetaWebhookSessionThreadIdledEventData` are separate members of the union. "Terminated" appears in the status and thread families but not among the eight types for the session itself. "Created" exists for sessions and for threads, and the status family has no such type. "Rescheduled" and "RunStarted" belong to the status family alone.